**`"stream": true` with the code execution tool**

`"stream": true` makes the Claude API send code execution events as they occur, and it treats input and output differently. The input to a sub-tool, such as `bash_code_execution` for Bash commands, comes incrementally in `input_json_delta` events whose `partial_json` field holds the JSON text. A result block is not split up: it is delivered whole in a single `content_block_start` event.

```sse
event: content_block_delta
data: {"type": "content_block_delta", "index": 1, "delta": {"type": "input_json_delta", "partial_json": "{\"command\": \"python analyze.py\"}"}}
```